`Example` is the type for one row of the eval set in the hillclimb state schema (v2), which the claude-api skill's renderer reads from `state.json` to build `report.html`. Three fields are required:

```ts
id:      string,
prompt:  string,
results: { [variant_id]: RepResult[] },
```

`results` is keyed by variant id, and each value is an array of `RepResult` objects, one per repetition. That array may be empty for a given variant. The remaining fields, `split`, `tags`, `meta` and `attachments`, are optional.